**Where to put a new writing style for a Claude Agent SDK agent**

To give an agent an additional way of writing for a particular audience, create one more markdown file, since every output style gets a file of its own. That file belongs under the directory set as `cwd` in the Python `ClaudeAgentOptions`. With `cwd="chief_of_staff_agent"`, as in the Claude Cookbook chief of staff example, `executive.md` sits in a subfolder of that directory, and loading it requires `setting_sources=["project"]`. The subfolder is `.claude/output-styles/`.